**Q: Kidney disease example in the bio-research risk assessment skill: what's the risky assumption?**

In that worked example from Anthropic's bio-research plugin, the project is a bacterial therapy for chronic kidney disease, and the high-risk assumption is stated as "Key uremic toxins leading to effects can be determined." It receives a risk score of 4, on the skill's scale running from 1 (very likely) to 5 (very unlikely), and its timeline is listed as unknown. The skill describes the problem as a critical assumption with an unclear path to resolution. In other words, the project depends on identifying which toxins cause the effects, yet there is no clear route or schedule for settling that question.